**Does someone have to kick off each Tenable Hexa AI job by hand?**

No. Tenable Hexa AI, which is powered by Claude, enables an autonomous fleet of agents to run on a scheduled cadence. According to its Claude Marketplace listing, the agents automatically handle daily vulnerability triaging, health checks and routine tasks "without human delay." Because the work follows a schedule, a recurring job such as the daily triage of vulnerabilities does not wait for a person to start it. Hexa AI does this as the agentic AI engine of the Tenable One Exposure Management Platform.